**Q: Bold, italic, strikethrough in Slack. Which characters?**

Slack's own markup syntax, called mrkdwn, uses single asterisks for bold, underscores for italic and tildes for strikethrough. The slack-messaging skill in the partner-built Slack plugin (anthropics/knowledge-work-plugins repository) gives the three forms as follows, in that order:

```
*text*
_text_
~text~
```

Bold is the one that the skill warns about. It lists `**bold**`, the double-asterisk form from standard Markdown, among the common mistakes to avoid, because Slack uses `*bold*` with a single asterisk on each side. Its formatting table repeats the point with the note "Single asterisks, NOT double".